The **Workspaces** section of an OpenTelemetry destination in the Claude Console can be edited after the destination is created. It controls which workspaces' Claude API spans the destination receives. Open the OpenTelemetry settings page at https://platform.claude.com/settings/opentelemetry and make sure the **Workspace** filter shows **All**. Then click the destination, change the section, and click **Save**.